**How does the Zoom plugin's web skill want me to pass the auth server URL and SDK key into a Vite React app?**

The Zoom Meeting SDK Web skill (`zoom-meeting-sdk-web`), part of the partner-built Zoom plugin in Anthropic's knowledge-work-plugins repository, puts both values in a `.env.local` file. `VITE_AUTH_ENDPOINT` holds the URL of the auth server, the backend that the React app calls for a meeting signature, and the template shows it on port 4000. `VITE_SDK_KEY` holds the SDK key.

```bash
# .env.local
VITE_AUTH_ENDPOINT=http://YOUR_AUTH_SERVER_HOST:4000
VITE_SDK_KEY=your_sdk_key
```

The application code then reads each variable through `import.meta.env`:

```tsx
const authEndpoint = import.meta.env.VITE_AUTH_ENDPOINT;
const sdkKey = import.meta.env.VITE_SDK_KEY;
```

Replace `YOUR_AUTH_SERVER_HOST` and `your_sdk_key` with your own values.